When AI takes over routine tasks in a field, some foundational concepts may matter more for students and others may matter less. An educator can trace that shift by asking Claude about tasks that are already automated and tasks likely to be automated soon, then discussing the consequences for what students learn. Claude Academy's teaching AI Fluency course includes this discussion in the exercise titled "Exploring AI's Impact on Your Curriculum".